The hosts `claude.googleapis.com`, `aiplatform.googleapis.com` and `api.anthropic.com` each say something different about how code reaches Claude. The first belongs to Claude Models on Google Cloud (Anthropic managed), in which Anthropic operates the Claude API. The second is one of the Agent Platform hosts of Claude Models on Google Cloud (Google managed), in which Google operates Claude models. The third, called with an API key, is outside both Google Cloud offerings.